Midway through summarizing town-council recordings, a local newspaper's agent paused. The developer suspects that it ran out of its spending allowance, and she also wants the exact JSON that the server recorded just before the pause.

Two tabs of the Inspector panel cover this in the Console session viewer for Claude Managed Agents (Developers and Admins only; press `d` to toggle the panel). The **Session** tab shows the session's details and metadata, along with a chart of cumulative cost against the budget, so she can see whether spending reached the cap.

The **Events** tab lists raw events in server order, with the JSON of each one. It also has a **Deltas** view, which is limited to messages that streamed while the page was open. A message that streamed before she loaded the page is outside that view.